**Reference Guide: Tool Groups in Blackthorn Forge MCP**

Blackthorn Forge MCP for Native Salesforce Event Management, found in the Claude marketplace, is Blackthorn's MCP server, a connector that supplies Claude with tools. It works live against a Salesforce org, letting Claude create, query and report on events, attendees, tickets, sessions, forms and email campaigns in Blackthorn Events, the product that makes Salesforce an event platform. Blackthorn says that no exports or copy-paste are needed. The main tool groups are as follows.

| Group | What Claude can do |
|---|---|
| Events, sessions & tickets | Create and update events, ticket types and sessions; clone an event |
| Attendees & registrations | Create, update, look up and manage records |
| Speakers & sponsors | Create and update records tied to the team's events |
| Forms | Build registration forms, add questions, create managed dropdowns |
| Email & audiences | Browse templates, list segments/audiences, schedule campaigns, pull performance metrics |
| Reporting | Produce the outputs listed below |

Cloning begins with a dry-run preview, and Blackthorn says that it takes seconds.

The reporting group covers ten kinds of output:

- dashboards
- event metrics
- ROI
- pipeline/finance snapshots
- registration funnels
- attendee status
- session popularity
- email performance
- donation reports
- CSV export

Email results appear in two groups. Email performance is one of the reporting outputs, and the email and audience tools can also pull performance metrics.